**Q: Does the ad tool in Claude for Small Business only work with TikTok?**

No. The `ad-manager` skill in the Claude for Small Business plugin, described as "The ads consultant that becomes an ads agent," reads paid-ad performance in two ways. For TikTok it reads the data natively through the TikTok Ads connector. For other ad platforms it uses a Zapier connection set up by `build-connector`, the plugin's skill for linking tools that have no official connector.